`/security-review` was changed in Claude Code 2.1.323 (November 12, 2026) to ask before Claude runs it. The same change covered the inline git commands in skills, which were made to stop in bare-repository worktrees and similar folders until you allow them. The release described this behavior as applying outside auto mode and bypass mode.